**I set up our own OpenTelemetry collector for Claude in Word and I can see the prompts, but not what Claude said back. Did I misconfigure something?**

Probably not. Claude for M365 leaves the text of Claude's chat replies out of the telemetry it exports to a custom OpenTelemetry collector, even though that export carries prompt content, tool inputs and outputs, session identifiers, and document references. The reply text appears only when an administrator-managed settings document selects it. Some text that Claude wrote does still reach you by another route: when Claude passes content to a tool, such as a drafted email or a script, it is recorded in the `tool.input` attribute of the tool span, up to the attribute size cap.